Will an edited conversation be rejected when the request says nothing about how to handle a failed prefix check? Outside Claude Opus 5.6, Claude Sonnet 5.6, Claude Fable 5.2, Claude Mythos 5.2 and Claude Mythos 5.1, there is no general answer: the preserved-thinking 400 may come or may not. Bedrock and Vertex add one firm case for those other models, in that accounts and projects whose Claude usage there began on or after August 31, 2026 are subject to the 400, while older ones remain unpredictable. All of this describes requests with `prefix_mismatch_behavior` unset.